**When a court rejects one of ABC Legal's filings, does an employee have to kick off the diagnostic agent by hand?**

No, the eFiling Rejection Diagnoser fires automatically when a court rejects a filing. This agent, one of ABC Legal's fleet built on Claude Managed Agents, reads the job details, checks the court's rules, and posts a diagnosis to Slack in about a minute. According to Anthropic's August 2026 customer story about the legal document delivery company, that same work used to consume hours of an employee's day.